A product manager opens his team's onboarding mockup on claude.ai/design to fix a typo and finds he can't edit anything. A colleague moved the project to Claude yesterday, and he asks whether it can be switched back.

It can't. Once a project moves from standalone Claude Design to Claude, the standalone copy is read-only for everyone, and the change can't be undone. The project now exists as an artifact on the Artifacts page in Claude, and most sharing carries over to it. The team's chats and comments did not come along. They stay in the read-only standalone copy, where he can read them until the standalone version closes on December 14, 2026. Downloads don't include them, so feedback worth keeping should be saved before that date.